**Q: Do I have to pay for a benchmark run to get a "before" number for my Claude API spend?**

Often you don't. The baseline cost per task should be whichever honest number is cheapest to get, tried in order. History comes first and is free: usage and cost reports, or the `usage` objects your application has logged. A paid baseline run comes second, using your eval or a replay of representative real requests, and `/claude-api cost-optimize` gets your approval before running it. If you decline that spend, the fallback is an estimate built from the code plus any bill figure you can read off the Console. That figure is labeled as an estimate, and the audit continues.